A school's IT technician runs a Python agent that tidies shared folders with shell commands. He wants a readable line printed before each command runs, and he needs to know which details are always there.

In the Claude Agent SDK for Python, shell commands go through the built-in `Bash` tool. Only `command`, the string to execute, is required. Three inputs are optional: `timeout` in milliseconds, `description`, which is a clear and concise summary of 5 to 10 words, and `run_in_background`, a boolean that runs the command in the background when true. A `PreToolUse` hook with the `Bash` matcher can read these from `tool_input`, using `.get()` for the optional ones.

```python
from claude_agent_sdk import ClaudeAgentOptions, HookMatcher

async def log_bash(input_data, tool_use_id, context):
    tool_input = input_data["tool_input"]
    print(tool_input["command"], tool_input.get("description"))
    return {}

options = ClaudeAgentOptions(
    hooks={"PreToolUse": [HookMatcher(matcher="Bash", hooks=[log_bash])]}
)
```